**Can a Haiku, Fable or Mythos model reason first?**

For these Claude models the answer is yes. `claude-mythos-preview` can, along with `claude-mythos-5`, `claude-mythos-5-1` and `claude-mythos-5-2`. In the Fable family, `claude-fable-5`, `claude-fable-5-1` and `claude-fable-5-2` can. The Haiku models that can are `claude-haiku-4-5-20251001` and `claude-haiku-5-5`. What they have in common is support for thinking, the Claude Platform feature that has Claude work a problem out before giving its reply.